**Adding a language's plugin from the Claude Code prompt**

With the language server binary already on your machine, the next step in a terminal is adding the code intelligence plugin that uses it. Start Claude Code with `claude`, then type the install command with your plugin's name before `@claude-plugins-official`. For Go, whose plugin is `gopls-lsp`:

```
/plugin install gopls-lsp@claude-plugins-official
```

Choose **Install for you (user scope)** in the panel, and wait for the message `Plugin is now active.`, which marks completion.